**The elements of Bain & Company's Claude rollout, as a checklist**

Bain & Company's deployment of Claude across its own firm is the reference point it uses when advising clients on enterprise rollouts, and its partnership with Anthropic, announced on August 25, 2026, builds on it. The rollout had these parts.

1. **Broad access.** Claude went to all 19,000 employees, as part of Bain's suite of AI platforms and tools, for internal operations as well as client work.
2. **Several products.** Teams work in Claude for Microsoft 365, Claude for Excel, Claude Code, Claude Cowork and Claude.ai. Their tasks include research, building and testing complex models, exploring multiple business scenarios, and pressure-testing inputs and assumptions.
3. **Learning resources.** Employees got onboarding materials, trainings and webinars.
4. **Expert support.** This was provided alongside those resources.
5. **Feedback tracking.** Bain ran ongoing surveys to follow user experience and gather feedback.

Items 3 to 5 reflect how the rollout paired access with enablement and governance. Bain points clients to that structure, rather than to access alone, when they plan their own deployments.

Steve Corfield, global head of business development and partnerships at Anthropic, noted that more than 7,000 Bain employees were actively using Claude within weeks. In his view, the speed and breadth of that adoption "signal what's possible when the right technology is paired with the expertise to deploy it effectively."